When a Claude skill never loads on its own, three gaps are worth checking, according to Anthropic's guide to building skills. The wording may be too generic, as with "Helps with projects," which the guide says won't work. It may lack the trigger phrases that real users would say. Where file types are relevant, it may fail to mention them. All three checks apply to the same place in SKILL.md, the description field, and the fix is to revise it.